A music label capped what its royalty-statement reconciliation could spend, and the cap ran out with the job unfinished. Finance decides to abandon it, but the app's request to halt the work is rejected with a 400.

The cap is a budget in Claude Managed Agents (beta), and the session is now `idle` with `budget_reached`. While it stays that way, any `user.message` returns 400. Workflow runs, the executions of a dynamic workflow that the agent started, are stopped or continued by a `user.message` asking the agent to do so. Both requests are therefore blocked, including the one meant to end the spending.

Raise or remove the budget first, then send the message. When raising it, note that the amount is in cents: "500" is $5. A run that the agent then stops ends with `result.type: "stopped"`.